Making a new RT ticket or changing an existing one from Claude involves four tools. Creation and updates go through `create_ticket` and `update_ticket`, while comments and replies are added with `add_comment` and `add_reply`. This group belongs to the tool list of RT (Request Tracker), the MCP server listed in the Claude marketplace that connects to a live RT instance over the REST2 API.